**Q: We only need a batch job that analyses past Zoom meetings, nothing live. I take it the Zoom plugin's REST skill alone covers that?**

That's correct. Pattern 5 in the Zoom plugin for Claude (partner-built, in anthropics/knowledge-work-plugins) is REST API + Reports, and it needs only the `zoom-rest-api` skill. No second skill is chained after it.

The plugin's guide, "Retrieve Meeting Details and Subscribe to Events", describes this pattern as supplying historical data, not real events. It is meant for historical analysis, batch processing, audit logs, compliance reports and backup/recovery systems, and for any case with no real-time requirements. A batch job over finished meetings fits that description, whereas work that must react during a meeting belongs to one of the guide's other patterns.